Someone who runs chat, phone or studio AI agents in GoHighLevel may want to understand what each one does, give it clear instructions, configure hours, follow-ups and actions, and check its real answers. The Claude plugin marketplace lists a MakeBox plugin for this work, one that turns an agent on only once the user has said yes. Its name is AI Agents for GoHighLevel.